The `text` field of `ComputerDoubleClickInput` in the Claude Messages API names a key combination to hold down during the double-click. It is an optional string and may also be null. Example values are `"ctrl"`, `"shift"` and `"ctrl+shift"`. `ComputerDoubleClickInput` is the input of the computer toolset's `double_click` action, and its other field, `coordinate`, gives the pixel position of the click.

```json
{ "coordinate": [320, 240], "text": "shift" }
```